**Is there a worked example of an agent that checks my repo on a timer, without me watching it?**

Yes. The Claude Cookbook recipe "Build a scheduled repository reviewer", published August 26, 2026, builds exactly that with the Claude Agent SDK for Python. The agent is read-only and unattended: on a schedule you choose, it sweeps the repository and reports back. It returns a verdict and a list of findings validated against a JSON schema, so a program can read the result by field. The notebook walks through the first two review cycles by hand and finishes by putting the same reviewer on a schedule.